What is left after you remove a session from Claude Managed Agents (beta)? Your uploaded files, memory stores, and vaults are still there until you delete them separately. The files the session produced are gone, and so is its history, which archiving would have preserved. Sandbox state follows a clock instead, being kept for 30 days after the sandbox is created. These four rules make up the Managed Agents retention policy.